Code that logs "organization does not exist" after a failed settings lookup in Anthropic's Compliance API may be recording something false. An organization outside your parent's tree, a non-UUID ID, and a parent lacking access all fail exactly as an unknown organization does, with 404 Not Found. When every lookup fails this way, ask your Anthropic representative, because access is switched on for each parent organization separately from other Compliance API endpoints. These rules belong to Get effective organization settings, `GET /v1/compliance/organizations/{org_uuid}/settings`.